**Q: I'm fairly new to single-cell work. I got a `velocity_std` array out of my veloVI model, but I have no idea where to put it or how to look at it. What now?**

Store it as a layer, reduce it to one number per cell, and color a UMAP by that number. This is the procedure in the veloVI reference of the scvi-tools skill, part of Anthropic's bio-research plugin. Here `vae` is the trained veloVI model and `sc` is scanpy.

```python
velocity_mean, velocity_std = vae.get_velocity(
    n_samples=100,
    return_mean=True,
    return_numpy=True
)

adata.layers["velocity_uncertainty"] = velocity_std

adata.obs["mean_velocity_uncertainty"] = velocity_std.mean(axis=1)
sc.pl.umap(adata, color="mean_velocity_uncertainty")
```

The full array goes into the layer `velocity_uncertainty`. Averaging with `axis=1` gives a per-cell value, which is saved in the `obs` column `mean_velocity_uncertainty`, and that column is the one plotted.